Which edit to a single Slack channel can stop Claude's running sessions there? One that changes how Claude acts when a Slack guest is in the channel. That behavior is set by the guest policy, one of the Claude Tag settings. An administrator who changes it on a channel with the Claude Tag API (beta, for Claude Enterprise organizations only) should expect that active sessions in that channel might end.